**Why a user can't turn claude.ai connectors back on**

A developer whose organization deployed `managed-mcp.json` misses their claude.ai connectors in Claude Code and tries to re-enable them from personal or project settings. Nothing changes, because the switch is honored only when an administrator sets it. It must come from server-managed settings, a system `managed-settings.json`, or device management in the form of an MDM-deployed plist or an HKLM registry key. The key the administrator would set there is `allowAllClaudeAiMcps`.